The attribute condition on a Google workload identity provider decides which tokens the pool accepts. When the provider refuses a token from a Claude Tag Google Cloud identity connection, the usual cause is that this condition didn't accept it. Begin troubleshooting with the organization ID written in the condition. If that ID is right, move on to the provider's issuer URL, which should be `https://identity.anthropic.com/agents`, and to its allowed audience.